**Q: Am I right that `checked: false` and `qty: 0` mean different things on a containment entry in the claude-for-manufacturing NCR?**

Yes. The plugin's nonconformance report (NCR) contract treats them as separate statements. The `qty` field gives the number of parts at a location, while the required boolean `checked` says whether anyone verified that location. Setting `checked: false` means not verified, which is different from zero. The contract singles this out as a field worth explaining: a location nobody has walked yet is, in its words, "the most dangerous kind of containment entry," and it must not read as clear.